**Building a timeline of delegation from the coordinator's side**

A transcript view of a Claude Managed Agents (beta) multiagent session needs two kinds of rows: work going out from the coordinator, and results or questions coming back. Reading the primary stream (the session-level one), outgoing tasks and follow-ups are the `agent.thread_message_sent` events, and incoming reports and questions are the `agent.thread_message_received` events. Do not carry these labels over to a subagent's stream, since "sent" and "received" always describe the thread whose stream you are reading.